The `timeout` of a prompt-based hook in a Claude Code plugin should usually be 15-30 seconds, according to the plugin-dev toolkit's hook migration guide in anthropics/claude-plugins-official. A prompt-based hook has an LLM apply natural language criteria, and setting an appropriate timeout is one item on the guide's migration checklist. Its hybrid example uses the low end of that range:

```json
{
  "type": "prompt",
  "prompt": "Deep analysis of bash command: $TOOL_INPUT",
  "timeout": 15
}
```